**Pasting the same background into every chat**

Luis writes grant applications for a youth orchestra. Each time he opens a new conversation with Claude, he pastes in the orchestra's history, last year's program details and a paragraph about the tone he wants. His two colleagues keep their own versions of that text, and the versions have drifted apart.

Projects in Claude, Anthropic's AI assistant, address this. A project is a dedicated workspace with persistent knowledge, custom instructions, and team collaboration. Luis can create one project for grant writing, add the orchestra's background as the project's knowledge, and write the tone guidance as its custom instructions. Because the knowledge persists, he no longer has to supply it at the start of each conversation. The team collaboration side of Projects lets his colleagues work from that same workspace rather than from separate pasted notes.